**`mode: mask` file entries in parent-supplied `sandbox.credentials`**

A `sandbox.credentials` file entry with `mode: mask` is reduced when it comes from parent settings, the settings a host app passes as it starts Claude Code. Claude Code forwards it sentinel-only: a mask over the whole file with `injectHosts` set to the empty list. With that list empty, the proxy never swaps in the real value for the entry, whatever the platform. Every structured-masking field is removed as well, so an extract pattern from the host can't displace a stricter mask that a different source defines for that path.